**Multi-site workflows in Claude Code's Chrome integration**

Claude Code's Chrome integration, which controls your browser through the Claude in Chrome extension, can coordinate one task across several websites. Claude moves between browser tabs to collect information and finish the job. For example:

```text
Check my calendar for meetings tomorrow, then for each meeting with
an external attendee, look up their company website and add a note
about what they do.
```

Using it takes a direct Anthropic plan (Pro, Max, Ultra, Team, or Enterprise), extension version 1.0.36 or later, and signing in to Claude Code with `/login`.